**Not ready to change models on Bedrock. What do we leave untouched during the 2026-10-21 migration?**

Two older jobs use a Claude model numbered 4.6 or lower through Amazon Bedrock. One goes through an Anthropic SDK, and the other sets the API version by hand. We won't swap models this quarter.

**Answer:** Leave both jobs on the API version they use right now, because Bedrock doesn't offer `2026-10-21` for models numbered 4.6 or lower. For the SDK job, that means staying on today's SDK version: an SDK's major version determines the API version it sends, so upgrading would change it. For the hand-written job, keep sending exactly the version value it sends today. Once a job switches to a Claude 4.7 or later model, it can move to `2026-10-21`.